Webflow SEO & Lead Generation – Automations.app, a plugin that audits Webflow URLs, delivers two things according to its Claude marketplace listing: prioritized fixes and a verification plan. The listing states that no account is needed to get them. It also discloses that the results may end with optional promotion for services from Automations.app or Poptin.